`This runner couldn’t use a folder on its machine` appears when a session fails to start on a runner in a Claude Code self-hosted environment (public beta, Team and Enterprise plans). The first place to look is the runner's log, at the lines marked `[runner:error]`. If the folder in question is a link to your clone of the repository, name the clone with the runner's `--repository-folder` flag.